**Hi, I'm new to Claude Platform and my team would like to run Claude Managed Agents on our own Kubernetes cluster. How do we get access to the self-hosted version?**

Contact your Anthropic account team, because that is how access to self-hosted Claude Managed Agents is requested. Your company may have been through this already. If you belong to a Claude Console organization that already has access, sign in to the Claude Console at https://platform.claude.com and switch to that organization. If none of your organizations has it, the request to the account team is the step to take.